**`CLAUDE_CODE_DISABLE_EXPERIMENTAL_BETAS`**

`CLAUDE_CODE_DISABLE_EXPERIMENTAL_BETAS`, set to `1`, makes Claude Code strip pre-release content from its API requests: pre-release `anthropic-beta` request headers, the body fields that pair with them, and beta tool-schema fields such as `defer_loading` and `eager_input_streaming`. MCP tool search is among the capabilities it removes. Use this environment variable when a proxy gateway rejects requests with an `Unexpected value(s)` error for the `anthropic-beta` header or with an `Extra inputs are not permitted` error.

```bash
export CLAUDE_CODE_DISABLE_EXPERIMENTAL_BETAS="1"
claude
```